Armanino is one of the largest accounting firms in the United States. Anthropic's Claude Platform customer case study describes the firm using Claude on Amazon Bedrock in its accounting and consulting services. By building AI into its workflows, the case study says, Armanino is reducing manual tasks, improving how it communicates with clients and speeding up innovation across three practices: audit, tax and consulting.